Claude for Excel deployment fails when the admin's role is activated through Microsoft Entra Privileged Identity Management (PIM). The cause is that the Integrated apps page in the Microsoft 365 Admin Center does not recognize roles activated through PIM. This is a known Microsoft issue with tracking ID 11126536. To work around it, deploy from an admin account that has the required role assigned as permanently active instead of PIM-eligible. Individual users can still install the add-in themselves.